`ctx.tabURL` decides whether a remembered approval can be reused in the `confirm` callback of the Anthropic TypeScript SDK's beta browser toolset, `browser_toolset_20260801`. The field holds the target tab's URL from the driver's last report. A callback that stores approvals per site should ask again whenever that URL is missing or has no host. Examples of URLs without a host are `about:blank` and a browser error page.